`audience` and `claims.tid` each do a limited job in an Anthropic federation rule for Microsoft Entra tokens. The first rejects tokens issued for other applications. The second is defense in depth: the issuer URL already pins the tenant, and `claims.tid` guards against configuration drift should the issuer record be edited later. Neither identifies a specific Azure workload, separately or combined, because every identity in the tenant can request a token for the Claude API audience. Workload Identity Federation rules need an identity match such as `oid` as well.